**Claude as a production monitor**

Claude is useful for more than writing code in an editor. It can also watch an application that is already running in production and automatically fix errors as they occur. Claude Academy's Claude with Amazon Bedrock course calls this arrangement an automated debugging workflow. Its value is timing: the workflow can catch a problem and resolve it before the application's users are affected.